**Custom summary wording gets a 400**

A crop-planning agent for farm co-ops condenses its history once it grows past a set size, with a note telling Claude to preserve field names and planting dates. After the agent moves to sending only new turns, the request is refused.

It combines two Claude API features: message threads (Messages API beta, header `message-threads-2026-08-12`), which store the conversation on the server, and compaction at a token threshold. Threads allow one form of that compaction: the `compact_20260112` edit with `pause_after_compaction` set to `true` and no `instructions`. The default for `pause_after_compaction` is `false`, so it must be set explicitly. Every other form returns a 400 error.

The supported form is available on the Claude API, Claude Platform on AWS, and Claude in Microsoft Foundry. If the custom `instructions` must stay, send the full conversation without `thread`.